Managed Agents event deltas, a beta feature of Claude Platform for rendering output while the model generates it, never preview tool use, tool results, or MCP results. Their scope is assistant text, and only the assistant text on the thread that the stream connection is reading. An application that opts in with the `event_deltas[]` query parameter therefore gets incremental prose from the agent, but it cannot follow a tool call or its result as it is being produced.